A query for the past hour of Claude activity may come back with nothing even though requests were sent and billed. Claude Platform's beta Usage and Cost Analytics API runs behind real time, usually by no more than 4 hours and sometimes by as much as 24. Until data lands for some part of the range, the response has empty `data` and `data_refreshed_at: null`, which doesn't indicate zero spend. In any response, the point where complete data ends is given by `data_refreshed_at`.